**Azure Key Vault + EFS customer key. What do they tag, and what do I need back?**

One additional tag, and three values in return. A customer creating their own Azure Key Vault key for Enterprise Frontier Safeguards (EFS) on Claude Platform follows Anthropic's Azure Key Vault guide. Where it adds the organization tag, they also add `anthropic-efs-user-profile`, set to their user profile ID with the capitals left intact. An ID such as `uprof_011CZkZCu8hGbp5mYRQgUmz9` goes in exactly as written. This differs from Google Cloud KMS, where the same-named label takes the ID in lowercase.

Ask the customer for the vault URI, the key name and the tenant ID. Before registering the key, confirm that the tenant really belongs to that customer, because Anthropic doesn't check key ownership.